**Subgraph serialization in the Claude Cookbook knowledge graph guide**

Subgraph serialization is the query technique in the Claude Cookbook's knowledge graph construction guide, which uses the Anthropic Python SDK. A knowledge graph stores entities as nodes and typed relations as edges. To answer a question, the notebook writes a relevant part of the graph as text triples (subject, predicate, object) and places them in the prompt for `claude-sonnet-5-5`. The model can then chain facts that never co-occur in a single document, which is called multi-hop reasoning.

```text
(Neil Armstrong) --[commanded]--> (Apollo 11)
(Neil Armstrong) --[walked on]--> (Moon)
```